A data scientist at a manufacturing company asks Claude, in a Cowork session in Claude Desktop, to install a library from the company's internal package mirror. The install cannot reach the mirror, although the administrator has listed its host, with a port, among the hosts that Cowork is allowed to contact.

The app version explains it. In third-party (3P) deployments, that list is the `coworkEgressAllowedHosts` setting, and an entry can carry a `:port` suffix. Before Claude Desktop v1.32352.0, shell commands and package installs in Cowork sessions could not reach a port-scoped host at all. Version 1.32352.0 (2026-08-17) changed the setting so that the `:port` suffix also applies to shell commands and package installs.

The administrator keeps the port-scoped entry as it is and updates the data scientist's app to 1.32352.0 or later.